Is a short continue request too small to be cached? On a Claude message thread (beta, header `message-threads-2026-08-12`), where the Messages API holds earlier turns, the size compared with the minimum cacheable length is the whole conversation plus `system` and `tools`; below that length nothing is cached. Turn-by-turn caching comes from one setting repeated on all requests, which the API places on the last cacheable block of each request's `messages`. That setting is the top-level `cache_control`, a fixed field on a thread.